Grant seekers using a nonprofit funding directory describe their project and get back fifty listings. The right program is usually in there somewhere, but often far down, and the developer's homemade scoring formula based on word overlap keeps promoting the wrong ones before Claude summarizes the top few.

A reranker is built for this step. It takes a query and a list of documents and returns the documents ranked by relevance to the query. Voyage AI by MongoDB, an outside embeddings provider that Claude Platform developers can use, offers rerankers alongside its embedding models.

The developer passes the project description and the fifty listings to `rerank()`, then sends the leading results to Claude. `rerank-3` has the highest accuracy and is recommended for most applications. `rerank-3-lite` is optimized for latency and cost instead. Both have a 32,000-token context length.